**How to name an email-agent action template**

A name like `forward-bugs-to-engineering` tells a reader what happens (forward), to what (bugs) and in which setting (to engineering). `archive-old-newsletters` and `summarize-ceo-weekly-updates` are similarly specific. These names come from the Claude Agent SDK's email-agent demo (anthropics/claude-agent-sdk-demos), where an action template defines an operation that users trigger with a single click in chat. The demo's Actions Specification (v2) recommends this style for new templates and calls it the verb-noun-context format.